# Decision Guide: Building Valuation Context in the S&P Global Corp Dev Tear Sheet

Valuation Context is the part of the Corporate Development (Corp Dev) tear sheet, in S&P Global's tear-sheet skill, that helps a team frame a potential bid. It supplies market context and is not a formal valuation, since Corp Dev teams run their own discounted cash flow analyses (DCFs). Claude's instructions branch on five questions.

**Is the target public?** If so, Valuation Context is required, and it must appear whenever the tools return valuation multiples. If the target is private, trading multiples are skipped, although precedent transactions remain useful where data permits.

**Did the user supply comparable companies (comps)?** Each supplied comp gets its own column. With none supplied, Claude uses the competitors tool to identify 3-5 public peers. The table sets the company against those peers and a peer median on EV/Revenue (NTM), EV/EBITDA (NTM), revenue growth % and EBITDA margin %. EV is enterprise value and NTM means next twelve months.

**Are peer multiples available?** Peer context is "essential, not optional", because multiples in isolation cannot show whether a target is cheap or rich against its peer set. If the tools lack peer multiples, the company's own are shown and selected peer names are listed below the table.

**Do the M&A tools return recent deals among peers or in the same sub-sector?** Those deals appear with Date, Target, Acquirer, EV ($M), EV/Rev and EV/EBITDA. If nothing is available, the sheet notes "Precedent transaction data not available from data source", and no multiples are fabricated.

**Is space short?** Ownership Snapshot (Section 7) is cut first, and Valuation Context stays.